**Q: I assumed I'd base64 my plugin marketplace zip into a JSON body for Claude's archive validation call. Is that how it's sent?**

It's a form upload instead. Validate Plugin Marketplace Archive (`POST /v1/organizations/plugin_marketplaces/validate_archive`) in the Claude API is sent with `Content-Type: multipart/form-data`, and the marketplace `.zip` goes in as a file in the form field named `archive`. In curl that looks like this:

```bash
-H 'Content-Type: multipart/form-data' \
-F 'archive=@/path/to/archive'
```

The part needs a filename. Omitting it, adding a second archive part, or including any other form field returns a 400. The zip must be DEFLATE- or STORE-compressed and at most 32 MB; a larger one returns a 413. Only Claude Enterprise organizations have this Plugins API endpoint. Claude Platform (Claude Console) organizations and organizations with HIPAA readiness enabled don't.